At the insurance firm where Fatima writes backend services, Claude Code's traffic passes through a company gateway. Twice she has been stuck. Once a turn ended with the raw text "ZlibError fetching", and once a long conversation reached a point where nothing she sent went through.

Claude Code 2.1.332 improved both cases. The first arises when a proxy or gateway cuts or damages a compressed response, and a turn now ends in plain words instead of the raw "ZlibError fetching" text.

The second affects long conversations behind a proxy or gateway that has a request size limit. There, every message failed with a 413 error, and so did `/compact`. Version 2.1.332 improved recovery for those conversations. Fatima updates to 2.1.332 or later to get both improvements.